If a developer's message or repository already shows which Claude API workload is meant, there is no reason to ask about it. Whatever does remain open is narrowed to one decision at most, placed at the end of the opening response beneath the findings. Grouping several choices under one list number does not get around the limit, since each thing to be decided is counted separately. The restriction questions sit outside this count. These rules govern the first reply of `/claude-api latency-optimize`.